On taking over a cluster from a departed colleague, an engineer at a library catalog vendor finds a note saying the agent sandboxes were "set up as ordinary containers." He wants to confirm the setup himself.

The note describes self-hosted Claude Managed Agents running sandboxes under `runc`, the standard container runtime, which is the fallback for nodes that can't run gVisor or Kata. The check begins with running a session so that a sandbox starts. He then lists the RuntimeClass, the Kubernetes object that selects the runtime and nodes for sandbox pods:

```bash
kubectl get runtimeclass runc
```

A correct setup shows `runc` as the handler. The other half of the check is to list the sandbox pods and confirm their runtime and node. He should also know that `runc` shares the node's kernel with agents' commands, so a kernel flaw can expose the node and its pods.